Permanent archiving is the outcome for some tunnels after a Tunnels API key could be exposed in a Claude Enterprise organization. Checking each tunnel closes the exposed-key response, but before that, certain research preview MCP tunnels are put through the beta tunnel steps, which cut off their access by archiving them with no way to undo it. The tunnels that get this treatment are the ones marked "This is a beta tunnel."